A permission prompt that is waiting for an answer in a non-interactive Claude Code run (`claude -p`) is handled according to how the run is stopped. If you send SIGTERM to the process, Claude Code leaves the prompt unanswered. If your program closes the session through the Agent SDK, the SDK ends Claude Code's input before sending any signal, and Claude Code cancels the prompt as soon as the input ends.